`anthropic-beta: managed-agents-2026-04-01` and `anthropic-version: 2026-10-21` are the two headers that every example request for Delete Session carries. Delete Session is the beta Claude API endpoint, `DELETE /v1/sessions/{session_id}`, that permanently deletes a Managed Agents session. The same pair of values appears in the examples for `api.anthropic.com`, for Claude Platform on AWS and for Google Cloud (Anthropic managed). In curl they are written as:

```bash
-H 'anthropic-version: 2026-10-21' \
-H 'anthropic-beta: managed-agents-2026-04-01'
```